The head of a city government's application security group has a long backlog of old code that nobody has checked for flaws an attacker could use. She asks whether an AI model in the government cloud could help her engineers locate those weaknesses and repair them, and whether her group could get it.

Claude Mythos 5.2 is offered for that purpose. According to Anthropic's announcement of November 30, 2026, teams can work with the model to find and fix vulnerabilities through Amazon Bedrock in AWS GovCloud (US). Access carries conditions: it is for U.S. public sector security teams that are both eligible and verified. Being a public sector team with an AWS GovCloud (US) account is not stated to be enough. Verification begins when the team's account owner or admin applies through Anthropic's Cyber Verification Program.